**Q: I assumed Mantle model IDs need some version tag on the end. What format should I give Claude Code?**

Leave the version tag off. On Mantle, the Amazon Bedrock endpoint that serves Claude through the native Anthropic API shape, a model ID begins with `anthropic.` and carries no version suffix. Two examples:

- `anthropic.claude-sonnet-5`
- `anthropic.claude-haiku-4-5`

A correctly formed ID doesn't mean your account can call that model. Which Mantle models you can use depends on what your organization has been granted, so pick one your account has access to. The Supported models page in the Claude API docs gives each model's ID and its access requirements.